**A prompt-size check that broke after an upgrade**

Dmitri inherited a Python service that measures each prompt before sending it to Claude. After he moved the Anthropic Python SDK from 0.38.0 to 0.39.0, the size check failed. The code relied on two client methods:

```python
client.count_tokens()
client.get_tokenizer()
```

Version 0.39.0 (2024-11-04) removed both legacy methods as a breaking change. Their functionality was replaced at that time by a beta API for token counting:

```python
client.beta.messages.count_tokens()
```

The snippets show method names only, without arguments. The replacement supports newer models and all content functionality, such as images and PDFs. That suits Dmitri's service, because users attach scanned invoices to their prompts. His fix on 0.39.0 is to rewrite the size check around `client.beta.messages.count_tokens()` and delete the calls to the two removed methods.